Free half-day workshops for small business owners were announced by Anthropic for Boston, Pittsburgh, Detroit, Minneapolis, Phoenix, Memphis, Savannah, Bentonville, Tampa, and Raleigh. Anthropic said it would run them in the fall together with its partner Tenex, for owners who want help getting started with Claude for Small Business. These ten stops made up the fall return of the Claude SMB Tour, which had its first leg in the spring.